A policy researcher clicks **Add** on the **Plugins** page, hoping to load a full package with commands and sub-agents. The upload and create options are there, yet all they let him add is a skill. He files a bug report.

The behavior comes from a setting chosen by his administrators. In Claude Desktop for Claude for Government, when administrators let users create skills but not add their own plugins, the upload and create options under **Add** add skills only. A plugin is the larger package, which can bring skills, slash commands, sub-agents, and hooks in one step, and installing one from a `.zip` file or having Claude build one requires that administrators allow users to add their own plugins. He can still open any plugin that his administrators have made available and click **Add** to install it.